**When exactly does Anthropic compare our MCP tunnel's egress address with the Claude IP allowlist? On every call?**

The check happens at two moments in Claude Enterprise: when setup runs, and when a tunnel client connects. A tunnel client that is already connected feels an allowlist change only at its next connection, and that next connection happens within 24 hours. A mistaken edit may therefore not surface right away. If an Owner deletes a cluster's address by accident, the tunnel client can stay connected for a while and then log `HTTP 403 Forbidden` when it next connects. A setup run from an address that is missing fails with 403.